Remote Control, publishing of artifacts, syncing of skills and plugins from claude.ai, messages arriving from other sessions, and the `/auto-mode-setup` command are all off under the HIPAA settings example for Claude Code in anthropics/claude-code. Six keys in the file handle this: `skillOverrides`, `crossSessionInbound`, `syncClaudeAiPlugins`, `syncClaudeAiSkills`, `enableArtifact` and `disableRemoteControl`. The built-in rules for auto mode, in which a classifier reviews each action in place of a person, remain in force through the `autoMode` key.